**Q: I'd like to describe my tool inputs and structured outputs with Standard Schema. Does the Anthropic TypeScript SDK handle that, and since when?**

Yes. Version 0.121.0 of the Anthropic TypeScript SDK (anthropic-sdk-typescript), released on 2026-08-26, added Standard Schema support to its helpers, covering both structured outputs and tools. If your project is pinned to an older release, upgrade to 0.121.0 or later before you rely on it.

Two other additions in that release may matter to you. It introduced the `updates` thinking display mode, which shipped as a beta, and it added support for Organization API endpoints. It also filled in missing `anthropic-beta` values.